**Setting up a new Confidence account from Claude Code**

Inviting users, setting up an SDK client and configuring a data warehouse on Snowflake, BigQuery, Databricks or Redshift are among the tasks in getting a new Spotify Confidence account ready. A setup wizard in Claude Code guides the user through them once this slash command has been run:

```
/confidence:onboard-confidence
```

The command and the guided onboarding behind it are part of the Confidence plugin for Claude Code.